**Q: If a payout shows up on only one side, either the processor's report or my books, I'd expect Anthropic's month-end-prep skill to label the two cases differently. Does it?**

It does, with a separate flag for each direction. While matching PayPal, Square, Stripe or Shopify settlements against the ledger's bank deposit lines, this skill from the small-business plugin handles one-sided items as follows. A processor settlement with no ledger deposit is flagged as "missing in the ledger." A ledger deposit with no settlement is flagged as "deposit not in processor data." The wording tells you which side lacks the record: your books in the first case, the processor's settlement report in the second.